**Anything a read returns must be a stored setting, right? Then `is_virtual` shouldn't appear on a Claude Tag channel that already has values.**

A value can exist without counting. In a `ccr_agent_updated` Activity Feed event, `is_virtual` in `updated_fields` means that nobody had stored a setting or attached a Bundle there before your API request. Two values are ignored for that test:

* A reply mode that a person chose in Slack, even when a read returns it
* The starting model of a code channel, which is a channel started from another channel

A channel whose only values are these can still show `is_virtual` when you change it with the Claude Tag API. That API is in beta and available to Claude Enterprise organizations only.